A QA engineer's tests fail in one of several terminals she has open in VS Code. Her usual move is to drag-select the output, copy it, and paste it into her message to Claude, and she often misses part of it.

The Claude Code extension for VS Code can add terminal output to a prompt by name. In the prompt box she types `@terminal:` and then the terminal's title. Spaces in the title have to be written as underscores. For a terminal titled "unit tests", she types:

```
@terminal:unit_tests
```

A one-word title needs no change and goes directly after the colon. Because the reference uses the title, she can pick the failing terminal out of the several that are open and ask Claude about that output.